**We already govern our agents with Willow. I assumed Claude usage would need a separate tool. Is that right?**

No. Willow has an integration with the Claude Compliance API that extends its agent governance to Claude usage. Willow's governance consists of an identity for every AI agent, permissioned access to tools and skills, and a full audit trail. With the integration, security teams can see and control agent activity across the organization.

Claude Enterprise plans and Claude Platform customers can use the Compliance API. In a Claude Enterprise organization, only the Primary Owner can enable it, from Organization settings > API. After that, create an access key on the same page and follow the Willow setup guide to connect.